**Agent commands can read the worker's environment**

Inside a self-hosted sandbox for Claude Managed Agents (beta), the commands an agent runs can read the environment variables of the worker, the process that executes the session's tool calls. A launcher should therefore forward as little as it can. One credential does belong there: the value that Anthropic issues for the session on the claimed work item. It goes to the sandbox serving that session and to no other, and it must never be written to logs. This value is the work item's secret, forwarded as `ANTHROPIC_WORK_SECRET`.